Curious about where the rules for incoming texts are kept, a system administrator goes looking on her own Mac and finds no settings file at all. She wonders whether that leaves her assistant open to anyone who messages her.

It does not. The iMessage channel plugin for Claude Code (`imessage@claude-plugins-official`) stores its access policy in:

```
~/.claude/channels/imessage/access.json
```

When that file is missing, defaults apply: `dmPolicy: "allowlist"` with an empty allowlist. An allowlist is the set of senders permitted to reach the assistant, so an empty one admits no other person. Her own texts to herself still get through, because self-chat always bypasses the gate. The plugin's `/imessage:configure` skill reads this same path when it reports on access, and treats a missing file as those defaults.